A clinical scientist supplied her own background for a forecast and allowed web search. She is curious which words end up in the searches: her background, the drug's name, or both.

Anthropic's Clinical Trial Forecast skill treats a search query as text sent outside. For that reason it tells the sub-agents doing its steps, whatever the step, never to put anything from the person's background into a query or a fetched URL. That background is kept in the intake/ folder.

The trial being forecast and its drug are handled differently. They are public and may be named freely. The exception is when asset.public in project.json is false; then the sub-agent follows the confidentiality rule that its prompt states. Under these instructions her background stays out of queries in every case, while naming the drug depends on that setting.